**No administrator to ask**

Elias translates novels at home and subscribes to Claude Max. He read that a Microsoft Entra Global Administrator must consent before anyone links Outlook to Claude, but his Outlook.com account has no IT department behind it.

That requirement is for work or school accounts. On Free, Pro, Max, and Ultra plans, the Microsoft 365 connector also accepts personal Microsoft accounts. These use their own separate Microsoft applications, which accept only personal accounts, so no tenant's applications or consent are involved.

Elias consents for his own account, with no admin step. Microsoft Entra controls such as Conditional Access and app assignment don't apply to this connection, so an organization can't govern personal accounts with them. To remove access, he disconnects in Customize > Connectors and can remove the permission in his Microsoft account.